**Self-test: predict what the Claude Tag API does**

These exercises cover domain entries (a Bundle's rules that allow or block Claude's requests to hosts) and credentials (the keys or passwords that a service requires). The Claude Tag API is a beta limited to Claude Enterprise organizations. Code fragments use the Python SDK's `client.beta.organization.claude_tag.bundles.domains.update` method.

**1.** An allow entry for `status.example.com` stores the methods `GET`, `HEAD`, and `OPTIONS`. You send `match={"methods": ["POST"]}`. Which methods remain?

*Answer:* Only `POST`, since a list in an update replaces the stored one. To end up with all four, send `match={"methods": ["GET", "HEAD", "OPTIONS", "POST"]}`.

**2.** Neither request in exercise 1 mentions `hosts`. What happens to the host list and to the entry's ID?

*Answer:* Both stay the same. Fields missing from an update hold their values, so the entry still names `status.example.com`, and its `apr_` ID is unchanged.

**3.** One Bundle in your organization blocks `uploads.example.com` on port 443. You try to add a credential for that host to a different Bundle. What comes back?

*Answer:* The error `credential_host_restricted`. A port 443 block in any of your Bundles is enough to trigger it.

**4.** A credential for `uploads.example.com` existed before the block entry was created. How is the conflict settled?

*Answer:* By the order of precedence, which ranks a channel's Bundles ahead of its workspace's and lets a block entry win at the same level. The error in exercise 3 concerns new credentials only.